A furniture retailer generates assembly instructions with Claude Managed Agents, and its TypeScript worker uploads the result as soon as the `for await` loop over the event stream finishes. Some customers get a manual that stops at step six.

The loop finishing is not proof that the agent finished. The session's SSE stream, opened with `client.beta.sessions.events.stream(session.id)`, can fail, and it can also end with no error before the turn is over. Only two events end a turn:

```typescript
case "session.status_idle":
  if (event.stop_reason.type !== "requires_action") break loop;
  break;
case "session.status_terminated":
  break loop;
```

Here `loop` is the label on the `for await` statement. An idle status whose stop reason is `requires_action` does not count, because the session is waiting on the client. The worker should record whether it read one of the two ending statuses and reconnect until it has, after an error or after a quiet close.